A platform engineer set a monthly budget for Claude's automatic fixes in the checkout repository. The budget was reached on Tuesday, yet on Wednesday Diego still sees Claude pushing commits to a lively pull request, and he suspects a bug.

This is how PR Steward treats a repository's monthly spend limit. PR Steward, which addresses review feedback and attempts to fix failing checks and merge conflicts, pauses on each pull request only after a quiet period on it. Until then it keeps working, including on new pushes and comments.

The behavior differs when PR Steward runs in a self-hosted environment. There it stops instead of pausing, and a person with write access has to start it again. In both cases, spend can pass the limit first, so Diego shouldn't treat the number as an exact ceiling. He changes it in the repository's **Edit** dialog on the **Claude Ship** page.